# Project Log: Three Days Setting Up a Summarizer with `ant apply`

**Monday.** Wrote two Claude Managed Agents definitions for the Anthropic CLI's `ant apply` command (`ant` 2.18.0 or later). The agent needs no web access, so `agents/summarizer.md` disables both web tools in its frontmatter and puts the system prompt underneath:

```markdown
---
name: Summarizer
model: claude-sonnet-5-6
tools: [{type: agent_toolset_20260401, default_config: {permission_policy: {type: auto}}, configs: [{name: web_fetch, enabled: false}, {name: web_search, enabled: false}]}]
---

You are a helpful assistant that writes concise summaries.
```

The second file, `environments/cloud.yaml`, is the create body for a cloud environment. Networking is limited, with package managers allowed:

```yaml
name: summarizer-env
config: {type: cloud, networking: {type: limited, allow_package_managers: true}}
```

Ended the day with a preview, which lists every field of the plan and modifies nothing:

```sh
ant apply --dry-run -v agents/summarizer.md environments/cloud.yaml
```

**Tuesday.** Ran the real sync from a terminal, because the confirmation prompt requires one:

```sh
ant apply agents/summarizer.md environments/cloud.yaml
```

The command showed its plan and offered (y)es / (n)o / (d)etails. After a yes, it created both resources and wrote `claude-lock.json`, the file in which `ant apply` stores the ID of each resource that it manages. Committed that file together with the two definitions.

**Wednesday.** Reworded the system prompt in the agent's Markdown body. No file names were needed this time:

```sh
ant apply
```

With no arguments, the command reconciles every file that `claude-lock.json` already tracks, which here means the agent and the environment.